# Review checklist: `scroll_to` and `form_input` blocks in the Claude Messages API

A checkbox far down a web page can be brought into view with `scroll_to` and set with `form_input`, two actions in the browser toolset of the Claude Messages API. This checklist covers what to verify when reading the tool-use blocks for them.

**Shared fields.** Both blocks are variants of the `BrowserToolUseBlock` union, as are those for `find`, `screenshot` and `left_click`.

- [ ] `type` is `"tool_use"` and `toolset_name` is `"browser"`.
- [ ] `id` is a string, and `caller` is a `ToolUseCaller`.
- [ ] `name` gives the action, and `input` has the shape belonging to that action.

**The `scroll_to` input.** This action scrolls an element into view.

- [ ] `target` is a `BrowserRefTarget`, that is, an element reference and not a coordinate.
- [ ] `tab_id` may be present or absent, since it is optional.

```json
{ "target": { "type": "ref", "ref": "ref_7" } }
```

**The reference.** A value such as `"ref_7"` has limits on where and when it works.

- [ ] It came from a prior `read_page` or `find` result.
- [ ] It is used in the tab that produced it, because references are scoped to that tab.
- [ ] No navigation or major re-render has happened since, because either one makes it stale.

**The `form_input` input.** Its type is `BrowserFormInputInput`, and the action sets a form element's value.

- [ ] The element is an input, textarea, select or checkbox.
- [ ] A checkbox is given a boolean.
- [ ] A select is given an option value or option text.